**My MCP tool descriptions are one-liners and feel thin. What does a thorough one contain?**

The `example_search_users` description in Anthropic's mcp-builder Node/TypeScript guide (v1 of `@modelcontextprotocol/sdk`) opens by saying what the tool does and does not do: "It does NOT create or modify users, only searches existing ones." Four sections follow.

- **Args** gives each parameter's type and meaning, with range and default where they apply.
- **Returns** shows the JSON output schema with commented fields.
- **Examples** lists "Use when" cases and a "Don't use when" case that names the alternative: "You need to create a user (use example_create_user instead)".
- **Error Handling** lists the messages returned, namely "Error: Rate limit exceeded" for a 429 status and "No users found matching '<query>'" for an empty result.